A colleague gave Hannah, a QA tester, the address of a repository full of useful plugins. Claude Code fetched it without trouble and then stopped with `Failed to add marketplace: Marketplace file not found at ...`.

This is how the add command reports the error `Marketplace file not found at <path>/.claude-plugin/marketplace.json`. A marketplace is a plugin catalog, and Claude Code cloned or downloaded this one but found no `marketplace.json` where it expected the file. By default, that location is `.claude-plugin/marketplace.json` at the root of the repository.

The fix depends on who controls the repository. Hannah doesn't host it, so she should ask the owner for the exact source they publish and add that. If she were the owner, she would place `marketplace.json` at that location and add the marketplace again.